Claude's Analytics APIs are what a program calls to report on Claude Code use. Claude Code is one of their two subjects, and the other is how people use Claude in a Claude Enterprise organization, the kind for apps such as claude.ai. They are separate from the similarly named Usage and Cost Analytics API, which reports token usage and cost. As with any administrative job done from code, the program gets an Admin API key or token before calling them.